**My records come from clinics in different countries and aren't all in one language. Am I right that the Health Data Avatar plugin for Claude can cope with that?**

You are, going by its Claude marketplace listing. The listing says Health Data Avatar (HDA) parses files in multiple languages and summarises them in the language you prefer, so a summary can be in a different language from the file it describes. It also states that HDA builds timelines and turns fragmented medical records into AI-readable context, that is, material in a form an AI system such as Claude can read.